**Where to choose legacy, auto or modern for a server in the MCP Inspector**

To decide whether the MCP Inspector handles a server as pre-2026-07-28 MCP (`legacy`), as MCP of the 2026-07-28 revision (`modern`), or by probing first (`auto`), there are two places to look. Users of the web client open **Server Settings**, which has a Protocol Era selector offering all three choices. Anyone working with a catalog or config file sets a field there instead. Every server carries its own value, and the field's name is `protocolEra`.